A code-migration service built on the Claude Agent SDK handles jobs for many client companies from one long-running worker. The developer wants Anthropic to see which client each job belongs to and plans to swap a label between jobs.

The label is a user profile ID, the `uprof_` value that identifies an end customer. With the Claude Agent SDK or Claude Code, it's sent by adding `anthropic-user-profile-id` as a custom header. A custom header is process-wide, so a shared worker is the wrong design: each end customer needs a separate process, configured with that customer's ID. The process must authenticate with a credential from the organization that created the user profile, and a claude.ai login isn't suitable. If the service runs through Amazon Bedrock, the header approach isn't the route to take, and the developer should contact the Anthropic account team instead.